**My retry loop treats every Claude API 429 as temporary and sleeps for `retry-after`. Today the header is absent and nothing ever succeeds. What's going on?**

That pattern matches your usage tier's monthly spend cap. When an organization reaches the cap, the Claude API returns a 429 that carries no `retry-after` header, and requests continue to fail until access resumes. Backing off and resending won't clear it in the meantime.

The assumption to drop is that all 429 `rate_limit_error` responses are alike. In code, check the error code to tell a spend-cap 429 from a rate-limit 429, and branch on the result. Your loop should also have a retry limit so that it can't run indefinitely against a failure like this one.